New hires on Keisha's team forget the house rules, such as running the linter before a commit. She notices that they do read the short hints that Claude Code shows while it is working, and she would like her reminders to appear there.

Those hints are spinner tips, and Claude Code 2.1.45 (February 17, 2026) added the `spinnerTipsOverride` setting to customize them. Its `tips` field takes an array of custom tip strings. The optional `excludeDefault: true` shows only the custom tips instead of the built-in ones.

```json
{
  "spinnerTipsOverride": {
    "tips": [
      "Run the linter before you commit",
      "Link the ticket in every pull request"
    ],
    "excludeDefault": true
  }
}
```

With this configuration the team sees only Keisha's two reminders. She includes `excludeDefault` because she doesn't want the built-in tips shown.